**Which Claude models have prompts kept for 30 days on every platform**

A 30-day retention period for prompts and outputs, applied on every platform that offers the model, marks a Claude model as a covered model. Anthropic keeps this data for safety work under a policy with an effective date of June 9, 2026. The covered label belongs to Mythos-class models and to any future model with similar capabilities that Anthropic designates. A model outside that group keeps its current terms, with no effect from the covered-model retention policy.